**My teammate set up an organization webhook in the Claude Console and closed the tab. Where can we view the signing secret again?**

You can't view it a second time. The Claude Console shows the signing secret once, at the moment you create an endpoint or replace its secret. Replacing it is the way forward, and the old secret stops working at once.

Go to the **Organization** tab of the Webhooks page at platform.claude.com/settings/webhooks. Managing endpoints there requires the `admin` organization role. The Console is an alternative to the Admin API for endpoints that receive encryption key events and customer-owned storage events. Organization webhooks are in beta on the Claude API.